**Who can tell that you published an artifact**

Whether your name shows on a shared Claude Code artifact (a live page on claude.ai) depends on the viewer. A colleague signed in to your organization finds your name in the title menu when the artifact is shared inside the organization, or in the page header when it's public. Anyone else opening a public link gets your username only after you add the artifact to your Claude profile. Without that step, the text shown instead of your name is `Content is user-generated and unverified.`